The director of a consumer protection clinic has experienced third-year students and a stack of debt validation letters to get out. She would rather have students edit a complete draft than build each letter from an outline.

The draft skill of the legal-clinic plugin, in Anthropic's claude-for-legal repository, has a setting for that. The supervisor's guide for each practice area holds a `pedagogy_posture` value, which decides how much of the writing Claude does. With the value `assist`, Claude is told to produce the work product and flag items for student review. The skill describes the learning model in one sentence: "The student edits and learns by reviewing."

She has to set this posture in the guide, because the default is `guide`. A draft made under `assist` remains a starting point that the professor reviews before anything goes out.